Over three years, a farm management platform has grown to about 900 functions covering irrigation, livestock records, seed orders and equipment servicing. Its developer wants one assistant on `claude-opus-5-6` to reach all of them, yet a question such as "When was the north field last watered?" needs only a few.

Claude Platform's tool search tool is built for catalogs of hundreds or thousands of tools. Tool definitions are not all loaded into the context window up front. Claude searches the catalog and loads just the tools that the request calls for.

In the Claude API request, the developer adds a search tool to `tools`:

```json
{"type": "tool_search_tool_bm25_20251119", "name": "tool_search_tool_bm25"}
```

All the farm tool definitions still go in the same array, and those meant for on-demand loading carry `defer_loading: true`. The search tool itself stays non-deferred. The feature is stable and available on Claude 4.5 and later models.